**Worked example: building a sales dashboard from pasted CSV data**

The README of the Data Analyst plugin (`data`) in anthropics/knowledge-work-plugins includes an illustrative workflow for the slash command `/build-dashboard`, which builds interactive HTML dashboards with filters and charts. The example reads:

```
You: /build-dashboard Create a sales dashboard with monthly revenue, top products,
     and regional breakdown. Here's the data: [pastes CSV]

Claude: [Generates self-contained HTML file]
       → [Includes interactive Chart.js visualizations]
       → [Adds dropdown filters for region and time period]
       → [Opens in browser for review]
```

**The input.** The user pastes CSV data into the request. The plugin does not require a data warehouse connection: without one, a user can paste SQL results, upload CSV/Excel files, or run SQL that Claude has written and return the results for analysis.

**The output.** In the illustration, Claude produces one self-contained HTML file. It holds interactive Chart.js visualizations and dropdown filters for region and time period, and Claude opens it in the browser for review.

**Neighboring commands.** A user who wants a publication-quality visualization made with Python has `/create-viz` for that purpose. Before sharing an analysis, the user can run `/validate`, which performs QA (quality assurance) through methodology, accuracy and bias checks.

**Related skills.** Skills are the plugin's areas of analytical practice. The `interactive-dashboard-builder` skill covers HTML/JS dashboard construction with Chart.js, filters and styling. The `statistical-analysis` skill covers descriptive statistics, trend analysis, outlier detection and hypothesis testing, and `data-validation` covers pre-delivery QA, sanity checks and documentation standards.